**Using a user's setting while keeping `&&`**

Viktor writes a Claude Code plugin whose hook runs tests and, on success, calls an address the user entered as the `webhook_url` option. He needs `&&`, so the command has to pass through a shell.

A command hook without `args` runs in shell form, and there a `command` that references `${user_config.*}` fails with an error instead of running. Shell-form plugin commands substituted those values only before v2.1.207. The option is still available as an environment variable named `$CLAUDE_PLUGIN_OPTION_<KEY>`. For `webhook_url`, that is `$CLAUDE_PLUGIN_OPTION_WEBHOOK_URL`:

```json
{
  "type": "command",
  "command": "npm test && curl \"$CLAUDE_PLUGIN_OPTION_WEBHOOK_URL\""
}
```

The alternative is to set `args`, which switches the hook to exec form, where `${user_config.*}` is substituted. No shell runs in exec form, so `&&` would not be interpreted there.